Samir is sketching an internal dashboard for his Claude Enterprise organization with one card per plugin marketplace. He needs to know which values he can place on a card before he draws the layout.

The data comes from Get Plugin Marketplace in the Claude API's Plugins API, `GET /v1/organizations/plugin_marketplaces/{marketplace_id}`. Its example 200 response has ten top-level fields:

```json
{
  "id": "marketplace_01HxQ3v9KpZ2mTn8RwLc4Ys7",
  "created_at": "2026-03-14T09:26:53.589793Z",
  "default_installation_preference": "auto_install",
  "last_sync_ended_at": "2026-03-14T09:26:53.589793Z",
  "last_sync_read_sha": "9fceb02d0ae598e95dc970b74767f19372d61af8",
  "name": "engineering-tools",
  "owner": {
    "type": "organization"
  },
  "source": "directory",
  "sync_status": "success",
  "type": "plugin_marketplace"
}
```

Samir could use `name` as the card title and show `sync_status`, `last_sync_ended_at` and `last_sync_read_sha` beneath it. When parsing, he should treat `owner` as a nested object with its own `type`, distinct from the top-level `type`. The remaining fields are `id`, `created_at`, `default_installation_preference` and `source`.